Claude Security, a beta capability in Claude for users on Enterprise plans, scans a codebase holistically. It builds an understanding of how the code fits together, and it traces data flows across files and across the repositories that belong to a project. Because of this whole-codebase view, Claude Security identifies complex, multi-component vulnerabilities and bugs that traditional rules-based scanners cannot detect.